Amazon Bedrock accounts should review the platform's data retention rules before switching to Claude Opus 5.6, a model that requires 30-day data retention unless the organization is eligible for zero data retention (ZDR). Retention that the account has already turned on for some other model can apply to Claude Opus 5.6 as well. The review should also include who can use the model in AWS GovCloud (US).